**Continuing through several pauses**

A long Claude API turn may pause more than once, so hand-written resuming code runs as a loop. On every pass, the newly completed blocks from `content` join the assistant message, the latest response's token replaces the value in `resumption.token`, and the request goes out again with edits limited to the fields permitted to change. The signal to make another pass in Resumable Messages, a beta feature, is that `stop_details.resumption` has the type `available`.